**Occasional slow turns in screenshot-heavy sessions**

An occasional slower turn during a Claude Code session with many screenshots can come from older images being dropped from the request. Every message that contained a dropped image is now different, and the prompt cache, which reuses only an exactly matching start of the request, stops matching at the first such message. Everything from there forward is processed again. The slowdown does not repeat with each added screenshot, because Claude Code's removal works in batches and each batch costs a single slower turn.